Ravi inherited a folder of validation files written years ago for draft-07 of JSON Schema, and he wants to reuse them for an accounting server's tools without rewriting them. He is unsure which version of the rules applies if he says nothing. The Model Context Protocol (MCP) 2026-07-28 schema settles it: in a `Tool`, both `inputSchema` (the parameters) and `outputSchema` (the structured output) default to JSON Schema 2020-12 when no explicit `$schema` is given. To keep draft-07 for an input schema, Ravi names that dialect himself:

```json
{
  "name": "calculate_sum",
  "description": "Add two numbers",
  "inputSchema": {
    "$schema": "http://json-schema.org/draft-07/schema#",
    "type": "object",
    "properties": {
      "a": { "type": "number" },
      "b": { "type": "number" }
    },
    "required": ["a", "b"]
  }
}
```

If he removes the `$schema` line, the same definition is treated as 2020-12.